System prompts in the Claude API are plain strings, sent with a request, that offer three key benefits. They give Claude guidance on how to respond. They let a developer specify a role, and Claude then tries to respond the same way someone in that role would. They also help keep Claude on task. A prompt that begins "You are a patient math tutor." specifies a role of this kind.